You do not need sample values to generate synthetic test data with the Claude Cookbook's Python recipe for prompt templates, but you can supply them if you have them. The recipe calls these "golden examples". To add one, build a dictionary with one key per template variable, such as `DOCUMENTS` and `QUESTION`, and append it to the list named `USER_EXAMPLES`, which is initially `[]`. An interactive version that collects each value through `input()` is included but commented out by default.

```python
example = {}
for var in variables:
    example[var] = input(f"Enter an example value for {var}: ")
USER_EXAMPLES.append(example)
```

Here `variables` is the set of placeholder names found in your template.